The **Enable** button on the **HIPAA compliance** card in the Claude Console may be disabled, and an organization admin who finds it that way should contact Anthropic support or the account team. A missing card calls for a different contact. Unless the Console hid it because the company confirmed that the organization doesn't process protected health information (PHI), the admin should reach the Anthropic sales team. Anthropic then executes the Business Associate Agreement (BAA) and enables HIPAA readiness for the Claude API organization.